The joint confirm, run as Step 5 of the eval-driven cost-reduction search order for a Claude-powered app, supplies the search's headline result. It is a pre-registered test of the full model, prompt and effort configuration, with effort re-sampled around the chosen point at n>=3, on held-out cases if any exist. It reports against the same three gates that judge individual changes: quality band, cost margin and mechanism.